**Worked example: scoring a brand guide and a sales call in Brand Voice**

The discover-brand skill of Brand Voice, Tribe AI's plugin for Claude Cowork, ranks brand material in two steps. It takes a weighted sum of five factor scores and then multiplies by a trust weight set by category:

```
final_score = (recency × 0.30) + (explicitness × 0.25) + (authority × 0.20)
            + (specificity × 0.15) + (consistency × 0.10)
ranked_score = final_score × category_trust_weight
```

The skill's ranking reference, `source-ranking.md`, applies this to two made-up items under default weights.

First is a brand guidelines document updated 3 months ago, in the AUTHORITATIVE category (official, approved brand documentation):

```
(1.0×0.30 + 1.0×0.25 + 1.0×0.20 + 0.7×0.15 + 0.7×0.10) × 1.0 = 0.925
```

Second is a Gong sales-call transcript from 2 months ago, in the CONVERSATIONAL category (brand voice implied by actual communications). It has recency 1.0, explicitness 0.2, authority 0.4, specificity 0.7 and consistency 0.4:

```
(1.0×0.30 + 0.2×0.25 + 0.4×0.20 + 0.7×0.15 + 0.4×0.10) × 0.6 = 0.345
```

Now suppose discovery finds no AUTHORITATIVE material at all. Scoring then adapts, and conversational patterns carry more prescriptive weight. The explicitness level "Inferred from conversational patterns" rises from 0.2 to 0.5, and "Implicit patterns in templates or examples" rises from 0.4 to 0.6, while the other explicitness scores stay as they were. The CONVERSATIONAL trust weight moves from 0.6 to 0.85. The same call is rescored:

```
(1.0×0.30 + 0.5×0.25 + 0.4×0.20 + 0.7×0.15 + 0.4×0.10) × 0.85 = 0.552
```

At a stated 0.552, the transcript now clears the 0.5 threshold for deep fetch, the stage where material is fully retrieved and analyzed. The adjustment lets conversational sources contribute meaningfully to guideline generation when a company has no formal brand guidelines.